Claude for Outlook reads mail and calendar through Microsoft Graph. According to the claude-for-msft-365-install plugin's consent command, the Graph token stays in the user's Outlook client and is never sent to the gateway or to Anthropic. For that reason the Microsoft Graph consent, which a Global Admin grants by opening a URL and clicking Accept, is the same regardless of which cloud serves the model.